Assessing debt capacity, or measuring returns by internal rate of return (IRR) and multiple on invested capital (MOIC), falls under leveraged buyout (LBO) models. Synergy modeling, acquisition valuations and accretion/dilution analysis fall under mergers and acquisitions (M&A) analysis. Energy, infrastructure and real estate projects are handled as project finance. Turnarounds, growth companies with J-curve projections and mature companies with stable cash flows are handled as corporate valuation. These four categories are the model types supported by `creating-financial-models`, a custom Claude skill in Anthropic's claude-cookbooks repository.